A chief financial officer expects first-round responses from a dozen possible acquirers of her company. She worries that each will answer different questions, and she asks her bankers what every buyer should be told to put in its response.

The process-letter skill in the Investment Banking plugin, from Anthropic's anthropics/financial-services repository, lists seven items for an initial indication of interest (IOI). The buyer should give a proposed valuation range as enterprise value and the form of consideration: cash, stock, earnout or rollover. It should state its financing sources and their certainty, its key due diligence requirements, an indicative timeline to close, and any conditions or contingencies. Finally, it should briefly describe itself and its strategic rationale. These items make up the IOI Requirements section, the third of six sections in the initial process letter or IOI instructions.